**What do I have to set up before Claude can operate a desktop?**

*Total beginner here. I added the computer use tool to my request. What else has to exist?*

You need a sandboxed computing environment, an isolated place where Claude can work safely with applications and the web. Declaring `computer_toolset_20260801` gives Claude the tools, while your application runs the calls. The environment has five parts:

1. A virtual display that renders the desktop Claude sees in screenshots.
2. A desktop environment that supplies a consistent graphical interface.
3. Applications for Claude to complete tasks with, such as Firefox or LibreOffice.
4. Tool implementations, the code that turns Claude's requests into real operations.
5. An agent loop, the program that passes actions to the environment and results back to Claude.